**The export job ended an hour ago, and the summary still returns 400**

An agent kicked off a data export through an async tool, got its results, and moved on. Now its request for a conversation summary, sent with the `compaction` parameter of Claude's on-demand compaction (beta header `compact-2026-09-04`, select models), comes back as a 400 error. Time passing won't help, and neither does the fact that the tool is done. The error applies while the history being sent still includes the earlier in-progress result. The thing to look for in `messages` is a `tool_result` block with `status: "running"`.